`CLAUDE_CODE_PROCESS_WRAPPER` is the Claude Code environment variable that wraps Claude Code's own processes, such as the background service, the sessions in agent view and the relaunch after an update. Claude Code runs the named launcher and supplies the Claude Code command as separate argv tokens, meaning individual arguments and not one combined string. The launcher then runs them with `exec "$@"`. Support starts at Claude Code v2.1.208. On Windows the variable is ignored, because the launcher contract depends on `exec`, which Windows doesn't support.